**Q: Help me understand something. If the agent is the one calling my custom tool in Claude Managed Agents, doesn't the API key end up inside its container at some point?**

It never does, because the agent only requests the call and your side performs it. The agent template declares the tool with a `name` and an `input_schema`, and carries no credentials (TypeScript):

```ts
tools: [{ type: 'custom', name: 'linear_graphql', input_schema: { /* query, vars */ } }]
```

When the agent wants the tool, it emits an `agent.custom_tool_use` event. Your orchestrator, meaning the process reading the session's SSE stream, receives it. If the call is allowed, the orchestrator makes the authenticated request with its own credentials and replies with `user.custom_tool_result`. The container gets the result and never sees the key.